# Decision guide: picking a thinking type and effort level from the Claude Models API

Before configuring thinking for a Claude API request, look up the model with `GET /v1/models` and read `capabilities.thinking.types`. Each entry has a `supported` boolean that says whether the model accepts that thinking type.

**You want the model to judge for itself.** Check `adaptive`. With this type the model decides whether to think and how much.

**You want to set the thinking budget.** Check `enabled`, which is extended thinking with a `budget_tokens` value chosen by the caller.

**You want thinking off.** Check `disabled`. It is false exactly when a request sending `disabled` gets a 400 from that model. A model with no thinking support reports true here, so a true `disabled` is no evidence that the model can think. `capabilities.thinking.supported` answers that question.

**You want thinking off in a tool-calling flow, with progress updates as thinking blocks.** Check `between_tools`. Thinking is turned off, and any short progress updates the model writes between tool calls come back as thinking blocks. Like `disabled`, the flag is false exactly when sending this type earns a 400 from the model.

**Then choose the effort level.** `capabilities.effort` reports support for effort (reasoning_effort) with an overall `supported` flag and one entry per level: `low`, `medium`, `high`, `xhigh` and `max`. The `xhigh` entry may be `null`.

**Mind the combination.** The flags describe each setting on its own. A request that sends `disabled` or `between_tools` can still be rejected for another reason, such as an effort level that the model does not allow with thinking off.